A consultant is setting up Claude Desktop on 3P for a client whose whole fleet runs Windows. Users will sign in with the Windows account picker, and she has reached the empty redirect field in the Microsoft Entra ID portal without knowing what belongs there.

On Windows, brokered sign-in goes through Web Account Manager (WAM), the OS identity broker, which has its own redirect URI. In the app registration that the feature signs in against, she opens **Authentication** and adds this under the **Mobile and desktop applications** platform:

```text
ms-appx-web://Microsoft.AAD.BrokerPlugin/APPLICATION_CLIENT_ID
```

She replaces `APPLICATION_CLIENT_ID` with that registration's own Application (client) ID, so the value differs from one registration to the next. This URI covers Windows only, and any Macs added later need a separate macOS redirect URI. The registration also needs **Allow public client flows** set to **Yes**.